**A Claude Code hook that goes away after succeeding**

A skill may need a hook that does its work successfully one time and can then be removed. Claude Code offers this through `once: true`, which takes effect in skill frontmatter and nowhere else. For tool events, the hook should match a single tool name like `Bash`.

Seeing such a hook fire a second time isn't necessarily a fault. A failure, a timeout, or exit code 2 in a synchronous run brings it back for the next matching event, and from v2.1.359 onward so does a JSON block or deny decision from a `command` hook.